To compare how two prompts handle the same task, a researcher on a genomics pipeline needs every agent run to see identical code. Teammates keep merging to the main line, so yesterday's run and today's start from different states.

The `checkout` field on a Claude Managed Agents `github_repository` resource pins what gets cloned. It is optional and accepts two shapes: `{type: "branch", name: "..."}` or `{type: "commit", sha: "..."}`. When omitted, the session uses the repository's default branch, which explains the drift. A commit fixes the starting point. In Python:

```python
resources=[{
    "type": "github_repository",
    "url": "https://github.com/owner/repo",
    "authorization_token": os.environ["GITHUB_TOKEN"],
    "checkout": {"type": "commit", "sha": commit_sha},
}]
```

To work from a named branch instead, pass something like `{"type": "branch", "name": "main"}`. Either form goes in the `resources` list of `client.beta.sessions.create`.